A marketing coordinator has just been told that his team now has a Claude add-on for website work. He opens a conversation and hesitates. Is there a command to memorize, or a menu where he must choose the correct tool before anything happens?

For the Build with WordPress plugin, the usage instruction in its marketplace listing is one sentence: "Ask Claude to build WordPress projects and the right skills activate automatically." The plugin includes several skills, among them ones for WooCommerce and Jetpack, and the request itself brings the fitting ones into play.

In practice he describes the work in ordinary language. Since he wants a staff page, he can type one of the listing's suggested prompts, "I need a custom block that displays team member cards," without naming any skill.